After a search step has gathered candidate passages, you may want the most relevant ones first before passing them to Claude. Voyage AI by MongoDB's rerankers do this: given a query and a list of documents, they return the list ordered by relevance, through the `rerank()` method and within a 32,000-token context. When latency and cost matter most, use `rerank-3-lite`, which follows `rerank-2.5-lite`. For top accuracy, and for most applications, the recommended model is `rerank-3`, the successor to `rerank-2.5`.